An editor proofreading a stock report wants readers to tell forecast years from past years on a regional sales chart, and wants ten year labels laid out legibly. The revenue-by-geography bar chart in Task 4 of the initiating-coverage skill, in Anthropic's anthropics/financial-services repository, does both through its x-axis labels. Projected years carry an "E" suffix. In the example, 2020 through 2024 are plain and 2025E through 2029E are marked.

```python
years_labels = ['2020', '2021', '2022', '2023', '2024',
                '2025E', '2026E', '2027E', '2028E', '2029E']
x = np.arange(len(years_labels))
ax.set_xticks(x)
ax.set_xticklabels(years_labels, rotation=45, ha='right')
```

The bars are positioned by index, and the text labels are attached afterward. Setting `rotation=45, ha='right'` tilts each label by 45 degrees and aligns it to the right.